**Quick one before I email our long-time customers about leaving `org:billing_attribution` behind. Do they need fresh user profiles, or some special migration flow?**

Neither. In Linked billing, a beta feature of Claude Platform, moving a customer off that deprecated scope uses "approve again": the customer repeats the same approval they completed when they first linked. The scopes you request change to `billing:attribution offline_access`. Reuse the customer's existing user profile, and leave the customer linked, with no unlink beforehand.

Prepare the app before sending the email. Its **Permissions** tab needs `billing:attribution` (under **Billing**) and **Offline access** turned on, and it needs a default workspace. A pushed authorization request sent within a few minutes of a scope change is refused until the change reaches `auth.claude.com`, so wait and retry.